The `logging` section of a self-hosted Claude Managed Agents server's settings has three keys. `logging.format` is `text` by default and also accepts `json`. `logging.level` is the lowest level logged: `debug`, `info`, `warn`, or `error`, with `info` as the default. `logging.errors`, `false` by default, adds the error messages of `4xx` and `5xx` responses to the log, and such a message can quote a value that the client sent. This file spells out the defaults:

```yaml
logging:
  format: text
  level: info
  errors: false
```